Once the Claude API has sent a piece of streamed text, that event stays as it was, and the API can't withdraw words that a user can already see. A response stopped by a safety classifier also ends like any other stream, with a normal close and without an error event. Only the stop reason, which arrives last, marks the case. This kind of ending is a streaming refusal.